**Practice drill: name the IAM action for each route**

Every API route on Claude Platform on AWS maps to an AWS IAM action written as `VerbNoun` under the `aws-external-anthropic` prefix. Work out each answer before reading it.

**1. Which actions authorize a POST to a collection path?** `POST /v1/environments` needs `CreateEnvironment`, `POST /v1/vaults` needs `CreateVault`, `POST /v1/memory_stores` needs `CreateMemoryStore`, and `POST /v1/webhooks` needs `CreateWebhook`.

**2. A console page issues a GET on the same four paths. What must it hold?** It needs the plural list actions: `ListEnvironments`, `ListVaults`, `ListMemoryStores` and `ListWebhooks`.

**3. What changes when the POST targets a single ID?** The call becomes an update. `POST /v1/environments/{id}` is `UpdateEnvironment`, `POST /v1/vaults/{id}` is `UpdateVault`, `POST /v1/memory_stores/{id}` is `UpdateMemoryStore`, and `POST /v1/webhooks/{id}` is `UpdateWebhook`.

**4. Which actions read one vault, one memory store or one webhook?** `GetVault` covers `GET /v1/vaults/{id}`, `GetMemoryStore` covers `GET /v1/memory_stores/{id}`, and `GetWebhook` covers `GET /v1/webhooks/{id}`.

**5. A job archives one environment, one vault and one memory store. List its actions.** Each call is a POST to the resource's `/{id}/archive` path, authorized by `ArchiveEnvironment`, `ArchiveVault` and `ArchiveMemoryStore` respectively.

**6. The job is changed to delete those three and a webhook. What does it need now?** A DELETE on each `/{id}` path requires `DeleteEnvironment`, `DeleteVault`, `DeleteMemoryStore` and `DeleteWebhook`. The archive actions do not authorize these routes.

**7. Which action handles `POST /v1/webhooks/{id}/regenerate_signing_secret`?** The answer is `RotateWebhookSecret`, one of the six webhook actions and the only one dedicated to the signing secret.